**Am I correct that the compliance-tracking skill in Anthropic's Operations plugin puts breach notification under HIPAA?**

That belongs to a different row. The skill's table of common frameworks lists breach notification under GDPR. For HIPAA, which it describes as focused on healthcare data in the US, the skill names three key requirements: PHI protection, access controls and audit trails. PHI stands for protected health information. The table is a short summary of key requirements, found in `operations/skills/compliance-tracking/SKILL.md` in the anthropics/knowledge-work-plugins repository, where HIPAA is one of five frameworks listed.